**`BetaProjectTagKey`: `type`, `id` and `key`**

`BetaProjectTagKey` is the object that represents a project tag key in the Claude Admin API for project tags, which is in beta for eligible Claude Enterprise organizations. Its `type` field is the object type and is always `project_tag_key`. Its `id` is a string that identifies the tag key and starts with the prefix `tkey_`. Its `key` field is the key's name, written as it appears in a project's `tags`. The List Project Tag Keys endpoint returns these objects in its `data` array.